An iOS developer keeps his app's code in `~/Documents` on a Mac mini in the office. From his laptop he connects over SSH with Claude Desktop, and browsing for the project gives him `Couldn’t open this path`. A session card can similarly read `Couldn’t access this folder`.

On a macOS remote machine, macOS can keep SSH logins out of folders under `~/Desktop`, `~/Documents` and `~/Downloads`. The first fix is to move the project out of those three places to another folder in his home directory.

If the code has to stay where it is, an administrator of that Mac can turn on **Allow full disk access for remote users** under **System Settings > General > Sharing > Remote Login**. That setting reaches beyond his account: it gives every remote user full access to the disk on that Mac.